Paying customers of a subtitle-translation service are mid-project when its developer adds a redirect URI, and the app's status flips to **In review**. The studios pay through Linked billing, a Claude Platform OAuth beta feature in which Anthropic charges a customer's linked organization for requests billed to it. The developer needs to know what to tell them.

Running work is unaffected: customers who linked earlier stay linked, and requests billed to them continue to work until Anthropic approves the change.

Two cautions belong in the notice. A studio that unlinks now can link again only through a person on the app's **Test users** list, so unlinking as a troubleshooting step is a poor idea. Also, a change to a spend cap during this period follows the rules for caps while testing. If Anthropic rejects the change, the limit on new connections stays.